A developer who wants to build voice, messaging, video, or AI agent applications with SignalWire can find a plugin for that purpose in the Claude marketplace. All four application types appear in the plugin's description. The plugin is called SignalWire, and its listing sits at the address claude.com/marketplace/plugins/signalwire.